**`stop_reason.event_ids` on a `requires_action` idle event**

`stop_reason.event_ids` names the tool calls that are still waiting on you in a Claude Managed Agents (beta) session. It accompanies a `session.status_idle` event with `stop_reason.type` set to `requires_action`, which the session emits when a call remains unanswered and it has no other work to do. With async tools, which let the agent keep going while a call waits, this idle event may be much delayed or never appear.